A clinic network's IT administrator notices that some developers sign in to Claude Code through the developer console, while others export an API key in their shell profile. She wants everyone to arrive through the company's Claude Enterprise login.

Claude Code's managed settings, which an organization deploys to its computers, handle this with `forceLoginMethod`. In the sample setup for a HIPAA-ready organization, the value is `"claudeai"`:

```json
{
  "forceLoginMethod": "claudeai"
}
```

Claude Code then directs developers to claude.ai sign-in instead of Claude Console. The key also deals with the shell-profile keys: whenever `forceLoginMethod` or `forceLoginOrgUUID` is set, Claude Code refuses sessions that authenticate with `ANTHROPIC_API_KEY`, `ANTHROPIC_AUTH_TOKEN`, or `apiKeyHelper`. Some sessions, such as Claude Console sign-ins and federation credentials, can still run without the HIPAA configuration even with the recommended keys deployed.